`Anthropic\Beta\Agents` is the PHP SDK namespace that holds the classes for configuring the agent toolset of Claude Managed Agents. Five of them cover the toolset itself, its default config, the `auto` permission policy and the two web tools. Each is built with its static `::with()` method. On SDK versions before 1.0.0, most `::with()` calls also require a `type:` argument.

```php
use Anthropic\Beta\Agents\BetaManagedAgentsAgentToolset20260401Params;
use Anthropic\Beta\Agents\BetaManagedAgentsAgentToolsetDefaultConfigParams;
use Anthropic\Beta\Agents\BetaManagedAgentsAutoPolicy;
use Anthropic\Beta\Agents\BetaManagedAgentsWebFetchToolConfigParams;
use Anthropic\Beta\Agents\BetaManagedAgentsWebSearchToolConfigParams;
```